On Amazon Bedrock, an agent picks up reusable domain expertise from folders, with no Skills API upload and no GitHub repository in the process. Bedrock is one of four platforms that carry this beta capability; the others are the Claude API, Claude Models on Google Cloud (Anthropic managed), and Claude Platform on AWS. The capability is skills in Claude Managed Agents, and its beta header is `managed-agents-2026-04-01`.